The `inference_geo` request parameter isn't supported by models released before February 2026, which are those prior to Claude Opus 4.6 and Claude Sonnet 4.6. As a result, `/v1/organizations/usage_report/messages` returns `"not_available"` in the `inference_geo` (data residency) dimension for their usage. The same value works as a filter that targets those models:

```text
inference_geos[]=not_available
```

This behavior belongs to the usage endpoint of Claude Platform's legacy Usage and Cost API, supported for Claude Console organizations.